**Q: If I let the SDK's tool runner drive my agent, will it execute leftover tool calls after a schema enforcement failure?**

Apart from some exceptions, no. Claude models later than Claude 5.5 can stop with `schema_enforcement_failed` when a response doesn't match its schema, and earlier tool calls can remain in that response. A tool runner, the SDK helper that executes Claude's tool calls for you, doesn't run those remaining calls in the Python and TypeScript SDKs.

Prepare for an exception if you've set an output format. The runner can then raise the same error as `client.messages.parse()`, which is `pydantic.ValidationError` in Python and `AnthropicError` in TypeScript. The SDK also doesn't retry at this stop reason, so resending the request is your code's job.